An open-source maintainer already starts agent sessions by hand to triage new issues. He wants that to happen every Monday without him, and he wonders how much setup he must supply and whether the agent can still see his repository.

A scheduled deployment in Claude Managed Agents (beta) takes the session configuration needed for execution plus a `schedule`, spelled `Schedule` in the C# and Go SDKs. Agent configuration and environment configuration are both required. Files, GitHub repositories, memory stores, and vaults are optional additions.

For the triage job, he passes his agent, his environment, at least one initial event to start the work, and the Monday `schedule`. He can also attach the repository as a `github_repository` resource, which requires a cloud environment. Memory stores and vaults can be left out if triage does not use them.